**Q: Did anyone outside engineering at Base44 get real results from Claude Fable 5? I'm a product manager and curious how far it went.**

A product manager at Base44, the vibe-coding platform, did. He wanted to bring native mobile app building inside Base44 and pointed Claude Fable 5 at the job. Anthropic's July 2026 customer story reports that after roughly two and a half hours he had a working environment that was about 90% of what the team needed to move to production. Changing Base44's native mobile infrastructure had been a bottleneck before, since only engineers with mobile expertise could do it. Base44's team still reviewed, tested, and approved the model's code before shipping.